When Claude Desktop 18.19841.0 or later ignores a local, bootstrap server or Enterprise Admin Console value for a key that the managed profile doesn't set, a related key in the profile can be the cause. For `relaunchEnforcementHours`, the causes include `configRecheckIntervalMinutes`, `egressProxyUrl` and `egressProxyPacUrl`. For `configRecheckIntervalMinutes`, the cause is `relaunchEnforcementHours`. Either proxy key pulls in the other one. For `installedUpdateEnforcementEnabled`, the profile key responsible is `installedUpdateEnforcementHours`.